**Wanting both reasoning and a dictated opening**

A developer on a Claude 4.5 or earlier model may hope to write the first words of the reply and also receive Claude's reasoning in a `thinking` block. One Messages API request can't deliver both. The call goes through without complaint, yet no `thinking` block appears in the response. The cause is the dictated opening, a prefill (an `assistant` message last in `messages`): when it's present, the Claude API regards extended thinking as off even though `thinking.type` is `enabled`.